To get one particular release of the Claude API command-line tool, a developer finds the version at github.com/anthropics/anthropic-cli/releases and appends it to the curl install command. For version 2.24.0 the result is `curl -fsSL https://platform.claude.com/install/ant.sh | sh -s 2.24.0`. If the goal is only to update a copy that was installed with curl, rerunning `curl -fsSL https://platform.claude.com/install/ant.sh | sh` does it. Both commands manage the `ant` CLI.